`tools` and `model` are the two Claude API request fields to hold constant for the life of a cached conversation. Prompt caching matches an exact prefix, and tool definitions render at position 0, before `system` and `messages`. Adding a tool, removing one or changing their order therefore invalidates the entire cache. Changing `model` has the same result for a different reason: caches are model-scoped, so the new model cannot read what was cached under the old one.